On Monday, an engineer at a cycling-tour operator archived the small agent that checked hotel opening dates. Nothing complained until Thursday night, when the weekly itinerary refresh, whose main agent delegates to that helper, failed and then stopped.

The delay is expected in Claude Managed Agents (beta header `managed-agents-2026-04-01`). The refresh is a scheduled deployment, and the helper is a subagent of its agent. The first trigger after the subagent is archived records a failed run with `agent_archived_error` and pauses the deployment.

Three steps, in order, bring it back:

1. Update the main agent to remove the subagent or replace it.
2. Update the deployment with the same agent ID in `agent`. A deployment keeps its agent version otherwise, so this moves it to the corrected one.
3. Call `client.beta.deployments.unpause(id)`.

Archiving the main agent itself is more final: it archives the deployment, with no run recorded.